The tab management members of Claude's browser use tool (`browser_toolset_20260801` on the Claude API) are `close_tab`, `list_tabs`, `new_tab`, and `switch_tab`, and their results take one of two shapes. On success, the `content` of the `tool_result` consists of one `browser_state` block, the structured tab report from your application, with no text block and no image beside it. The API composes the wording Claude reads from that block and the call. On failure, `content` carries ordinary error text, `is_error` is `true`, and no `browser_state` block appears.